Two administrators compare notes on Claude Desktop on third-party (3P). Mei configures devices through a bootstrap server and has never seen plugins update themselves in local Code sessions. Jonas uses the Enterprise Admin Console, sees plugins change regularly, and would like the behavior that Mei has.

One key can explain the gap. `disableNonessentialTelemetry` set to `true` stops automatic plugin updates in Code sessions, along with product analytics and Claude Code's other nonessential requests to Anthropic. With a bootstrap server this key is `true` by default, so Mei had it without setting anything.

Jonas sets the same key in the Enterprise Admin Console: he opens the **Telemetry & updates** page and turns on the **Block nonessential telemetry** switch. The change covers Code sessions that start after it reaches each device.